**Easily confused terms in Claude Code**

**Skill and custom command.** A skill is a `SKILL.md` file of instructions, knowledge or a workflow. You can run it with `/skill-name`, or Claude can load it automatically when it is relevant. It conforms to the Agent Skills open standard, extended in Claude Code with invocation control and subagent execution. Custom commands are the older form, and skills are their recommended successor. These two files both produce `/deploy` and behave alike:

```text
.claude/commands/deploy.md
.claude/skills/deploy/SKILL.md
```

Command files you already have keep working.

**Skill and plugin.** A plugin is a package: one installable unit bundling skills, hooks, subagents and MCP servers. Because a plugin's skills are named `plugin-name:skill-name`, several plugins can be installed together.

**Plugin and plugin marketplace.** The plugin is what you install, and the marketplace is the catalog you install it from. A marketplace lists plugins together with the location to fetch each one. Adding it is a one-time step, after which you install its plugins by name. Teams use a marketplace to distribute plugins.

**Projects and project settings.** Projects, with a capital P, is a feature in public beta. From a single ongoing conversation, Claude coordinates a stream of related work and runs every task in a separate session known as a thread. Project settings are something else: the configuration stored at `.claude/settings.json`.